**Three worked examples: from dashboard signal to program response at the IRC**

The International Rescue Committee (IRC) built offline health dashboards with Claude and piloted them in Burkina Faso. In three cases, a pattern on the dashboard led the team to look for a cause.

**Example 1: a rise that turned out to be good news**
- *Signal:* Across three health facilities, consultations for sexually transmitted infections (STIs) among people under 18 went from an average of 21 per month to 88, more than four times higher, since April 2025.
- *Inquiry:* The health team concluded that awareness of its youth-friendly services, and access to them, had grown. Young people who previously would not have sought care were coming forward.
- *Result:* Kristy Crabtree, the IRC's global lead of technology for programs, said the data confirmed that the modified approach to youth outreach was having a positive impact.

**Example 2: a gap between two numbers**
- *Signal:* From January through May 2026, more than 6,000 pregnant women attended prenatal checkups at IRC-supported facilities, while medical personnel attended only 1,762 births in the same areas. Nobody had seen this gap across facilities before.
- *Inquiry:* A field investigation found that women in conflict-affected areas travel to relatives in safer locations or rely on trained community midwives when health centers close.
- *Result:* The findings now inform service access, planning and outreach.

**Example 3: an early surge**
- *Signal:* Multi-month trend analysis caught a February 2026 spike in respiratory infections, with more than 25,000 pneumonia cases in a single month.
- *Inquiry:* The team traced it to unusually warm, dusty harmattan winds arriving ahead of the usual seasonal peaks.
- *Result:* The early catch informed the IRC's staffing and supply planning.